**Specification: a cost panel for Managed Agents sessions (Java SDK)**

This panel shows spend for budgeted sessions in Claude Managed Agents (beta). A budget is a hard cap on list cost, the session's consumption priced at public list rates.

**Field names.** The Java SDK, like PHP, exposes `max_list_cost`, `list_cost` and `stop_reason` as `maxListCost`, `listCost` and `stopReason`. A port to C# or Go reads `MaxListCost`, `ListCost` and `StopReason`.

**Spend figure.** Display `listCost`, which is in whole cents, beside the cap. The value is rounded to the nearest cent and may be off by up to half a cent in either direction from the exact amount used for enforcement. For example, an exact cost of 199.6 cents reads as `"200"` while still being under a `"200"` cap. The panel must not infer a pause by comparing the two numbers.

**Paused badge.** Turn the badge on when a `session.status_idle` event carries a `stopReason` of `budget_reached`. Ignore thread-level reasons for this purpose. A thread whose final request crosses the cap and also completes its turn reports `end_turn` on `session.thread_status_idle`, even though the session reports `budget_reached`.

**Cost at pause.** The stream first delivers a `session.thread_status_idle` event as each thread pauses, then `session.usage`, then the session's idle event. Because `session.usage` always directly precedes that idle event, the panel takes cumulative usage and list cost from the most recent usage event when the badge turns on.

**Label.** Title the figure "List cost", never "Amount billed". Negotiated discounts do not affect it. The cap is reached on the list-price total, so an organization with discounts might be billed less than the cap.